**Why a `\??\` path is refused on Windows**

An IT administrator named Greta looks after Windows laptops for an engineering team. A developer forwards her a complaint: a project's CLAUDE.md file includes another file through an odd path beginning with `\??\`, and Claude Code rejects it.

The rejection is deliberate. A path starting with `\??\` is a Windows NT-namespace path, and Claude Code 2.1.234 (August 17, 2026) made five kinds of file access reject it: remote file reads, session restore, CLAUDE.md includes, workflow scripts and file uploads. The change was a security hardening of the remaining pre-approval file accesses against the NTLM credential-leak vector.

Greta tells the developer to rewrite the include without the `\??\` form. To check that the team's laptops carry the hardening, she has people run `claude --version` and look for 2.1.234 or later.